For a first experiment with Claude Managed Agents, the agent (the persisted configuration that sessions reference by ID) needs just a label that people can read and a statement of which Claude model to run. Neither value is wrapped in an `agent:{}` object, because agent fields are top-level in this flat API. The label goes in `name` and the model ID in `model`, the only required fields:

```json
{"name": "Log triage", "model": "claude-opus-5-5"}
```